**VSDK_sendRawVideo**

VSDK_sendRawVideo is an official Zoom Video SDK sample for Windows that sends custom video as a virtual camera. It implements the `IZoomVideoSDKVideoSource` interface and sends frames with `sendVideoFrame()`. The samples guide in the Zoom plugin for Claude says it also demonstrates YUV frame creation and frame rate control, and places it fourth in the recommended learning path, under the heading of video injection.